**Offboarding someone today. What ends their Claude access, remote SSH machines included?**

Remove them from your Claude organization. That ends all of their sign-ins to it, including the Claude Code sign-ins on remote machines used by Claude Desktop SSH sessions. Where you remove them depends on who manages membership:

- **Managed at claude.ai:** remove the person under **Organization settings > Members**.
- **Managed by your identity provider through SCIM:** remove them in the identity provider instead. Delete or deactivate them, or take them out of every group mapped to a role.

The sign-ins normally end within a few minutes, counted under SCIM from when the identity provider has sent the change. Afterward, confirm on the **Members** page that the person is gone.